**What's the exact command for noting down the current CA's fingerprint before a swap? We brought our own server certificate to a Claude Enterprise MCP tunnel.**

Change into the directory holding the `ca.crt` of the certificate authority (CA) that signed your deployed `tls.crt`, then run:

```bash
openssl x509 -in ca.crt -noout -fingerprint -sha256 | cut -d= -f2 | tr -d : | tr A-F a-f
```

It prints the CA's SHA-256 fingerprint as lowercase hex with the colons stripped. Save that value in your records. Make sure the file really is the signer of the certificate in service, because at the end of the replacement an Owner finds the CA to revoke under **Certificates** by this fingerprint.